**Q: Isn't Claude's research feature limited to public websites? And what do I get back at the end?**

It isn't limited to the web. Claude's research feature draws on multiple sources across both the web and your integrations, so it can, for example, help you prioritize items from your calendar and email or update outdated internal documents with info from the web.

The result is an in-depth report. Research synthesizes the information from those sources, combining what it finds into one account. It is designed for comprehensive information gathering that takes five or more tool calls (individual actions such as searches) over 1-3 minutes, so simple factual questions are better sent to Claude's web search.